# How to Start Receiving Chat in a Zoom Meeting SDK Windows App

These steps follow the Windows C++ chat example in the meeting-sdk skill of the partner-built Zoom plugin for Claude, which lives in the GitHub repository anthropics/knowledge-work-plugins.

**1. Include the two required headers.** Meeting chat needs both of these:

```cpp
#include <meeting_service_interface.h>
#include <meeting_service_components/meeting_chat_interface.h>
```

**2. Write a chat event listener.** The example makes this its first numbered step. The listener is a class that inherits from `ZOOMSDK::IMeetingChatCtrlEvent`, the SDK's interface for chat callbacks. The example's class, `MeetingChatEventListener`, overrides eight of them: `onChatMsgNotification`, `onChatStatusChangedNotification`, `onChatMsgDeleteNotification`, `onChatMessageEditNotification`, `onShareMeetingChatStatusChanged`, `onFileSendStart`, `onFileReceived` and `onFileTransferProgress`.

**3. Handle new messages with a null check.** The SDK calls `onChatMsgNotification` when a new chat message arrives. The example reads nothing from the message until it has confirmed that both arguments are non-null:

```cpp
void MeetingChatEventListener::onChatMsgNotification(
    IChatMsgInfo* chatMsg,
    const zchar_t* content
) {
    if (chatMsg && content) {
        const zchar_t* msgContent = chatMsg->GetContent();
    }
}
```

**4. Get the controller and register the listener.** The chat controller, an `IMeetingChatController`, comes from calling `GetMeetingChatController()` on the `IMeetingService`. The example keeps the controller and listener in global variables and stops if the controller is null:

```cpp
IMeetingChatController* g_chatController = nullptr;
MeetingChatEventListener* g_chatListener = nullptr;

void initializeChat(IMeetingService* meetingService) {
    g_chatController = meetingService->GetMeetingChatController();
    if (!g_chatController) {
        return;
    }
    g_chatListener = new MeetingChatEventListener();
    SDKError err = g_chatController->SetEvent(g_chatListener);
    if (err != SDKERR_SUCCESS) {
        std::cerr << "Failed to set chat event listener: " << err << std::endl;
    }
}
```